`anthropic.NotFoundError`, `anthropic.BadRequestError` and `anthropic.APIConnectionError` describe three unrelated ways a Claude API call can fail in the Anthropic Python SDK. `NotFoundError` points to an invalid model or endpoint. `BadRequestError` marks a bad request and carries the explanation in `e.message`. `APIConnectionError` reports a network error, for example a dropped internet connection.

```python
try:
    response = client.messages.create(
        model="claude-opus-5-6",
        max_tokens=1024,
        messages=[{"role": "user", "content": "Hello"}],
    )
except anthropic.BadRequestError as e:
    print(f"Bad request: {e.message}")
except anthropic.NotFoundError:
    print("Invalid model or endpoint")
except anthropic.APIConnectionError:
    print("Network error. Check internet connection.")
```